Starting agent sessions on a recurring schedule isn't done by declaring sessions in Terraform. The Anthropic Terraform provider has no session resource, so that route is closed. A developer who manages agents with the provider and wants sessions to begin at scheduled times should use a scheduled deployment for the job.